**Per-minute Claude usage data: one day per request**

A dashboard that charts Claude usage or cost minute by minute can fetch no more than 24 hours in a single request. It must also state an explicit `ending_at`, a rule shared by hourly and daily bucketing. In the Usage and Cost Analytics API, currently in beta, any `time_bucket_width` triggers the `ending_at` requirement, and `time_bucket_width=1m` is the setting with the 24-hour cap.